To review an entire design system with Anthropic's Design plugin, a user types `/design-system audit`. Documenting a single component takes `/design-system document [component]`, and designing a new component or pattern takes `/design-system extend [pattern]`. These three invocations are the modes of the plugin's design-system skill, which advertises them in this argument hint:

```
argument-hint: "[audit | document | extend] <component or system>"
```